**What's the right shape for a production job that walks back through older Compliance API Activity Feed entries?**

That job is a backfill loop, driven by two response fields: `last_id`, the cursor for the next page, and `has_more`, the stop signal. Begin from your stored cursor, or omit `after_id` to start from the beginning. In pseudocode:

```text
cursor = stored_cursor
loop:
  if cursor is not null:
    page = GET /v1/compliance/activities?after_id={cursor}&limit=100
  else:
    page = GET /v1/compliance/activities?limit=100
  store(page.data)
  if page.last_id is not null:
    cursor = page.last_id
  if not page.has_more: break
persist(cursor)
```

Activities sort newest first, so each `after_id` request reaches older entries. Keep going until `has_more` is `false`, and persist the final `last_id` only once every page that it covers has been stored.